**Why a script that defers everything goes too far**

Imagine a migration script that walks through a Claude API request's `tools` array and sets `defer_loading: true` on every entry. The result breaks a requirement: something has to remain non-deferred, meaning loaded from the start. The initial context of Claude 4.5 and later models is made up of the search entry plus whichever tools lack the flag, and nothing else from the catalog. The script should skip at least one entry, and the one to leave unflagged is the tool search tool.